**How much delay a longer uncached prompt adds on the Claude API**

About a quarter of a second per 100,000 input tokens was the added wait measured on the Claude API for fresh prompts with no caching. Moving from roughly 17,000 to 200,000 tokens took Haiku 5.5 from 0.50s to 1.02s, Sonnet 5.5 from 0.44s to 0.94s, and Opus 5.5 from 0.52s to 0.96s, around half a second apiece. Every request asked for a one-token reply, and only the fastest of three runs counted, which left out moments when the service was busy. The figures came from the Claude Cookbook's latency test dated November 2, 2026, and service conditions can shift them.